**The one word left over from the picture code**

Tomás builds study tools for a language school. He copied his working Python code for sending pictures to Claude, pointed it at a grammar handout saved as a PDF, and updated the media type. Reviewing the change, a colleague noticed that the content block still began with `"type": "image"`.

In the Claude API, a user message can hold a list of content blocks, and each block's `"type"` field says what kind of content it carries. Pictures use `"image"`. A PDF uses `"document"`. Tomás needs to change that outer field as well as the media type. The inner `"type"`, inside `"source"`, is a different field: it is `"base64"` and describes how the file's data is encoded.

```python
{
    "type": "document",
    "source": {
        "type": "base64",
        "media_type": "application/pdf",
        "data": file_bytes,  # base64 string of the handout
    },
}
```